A small web agency wants its coding agent to follow the house rule on tabs from the first session, and expects to revise that rule later from a script.

A Claude Managed Agents memory store suits this: it holds small text files, called memories, that persist across sessions. It is in public beta under the `agent-memory-2026-07-22` header, which the SDK sets. In Python, `memories.create` takes the store ID first and returns the new memory object:

```python
mem = client.beta.memory_stores.memories.create(
    store.id,
    path="/preferences/formatting.md",
    content="Always use tabs, not spaces.",
)
```

Keep `mem.id`. Updates are addressed by ID, so that value is the first argument of any later change:

```python
client.beta.memory_stores.memories.update(
    mem.id,
    memory_store_id=store.id,
    content="Always use tabs, including in templates.",
)
```

Running the create again fails with `409` while a memory exists at that path. Credentials, API keys and tokens never belong in a memory, since memories are replayed into later sessions.